Three days of generated level art sit in one session's working folder at a board-game studio. The agent is frozen, and the developer wants that session closed for good while keeping the art.

Archiving closes it on a self-hosted Claude Managed Agents server, but the order of steps decides whether the files survive. An archive can't be undone, and the session can lose `/workspace` at the stack's next check, which can come at once. With the agent paused, follow all the steps to stop the sandbox, copy the files, and only then archive the session.

Make the copy with a tool that doesn't follow symbolic links, such as `tar`, and confirm that it printed no error and that `tar -tf` lists the expected files. If an administrator set the pause, the built-in roles let only an administrator archive the session.